A fintech platform team reads a Slack channel's Claude configuration, sees a reply mode in the response, and then changes the instructions by API. The logged event marks the channel as previously unconfigured, and the team suspects a bug.

The marker is `is_virtual`, found in `updated_fields` of Claude Tag's `ccr_agent_updated` Activity Feed event. It means nobody had stored a setting or attached a Claude Tag Bundle there before the API request. Two values are excluded when deciding what was stored. One is a reply mode picked by a person in Slack, and the exclusion holds even if a read returns that mode. The other is the starting model of a code channel, meaning a channel started from another channel.

So a readable reply mode and `is_virtual` can both be correct for one channel. The Claude Tag API is a beta for Claude Enterprise organizations only.